Legacy is the status Anthropic gives a Claude model that will no longer receive updates and that might be deprecated in the future. The word "might" matters: deprecation is a possibility for a Legacy model, not something that has already happened. Active is the stronger status, meaning the model is fully supported and recommended for use. Both differ from Deprecated (still functional, no longer recommended) and Retired (no longer available, so requests fail).